**We run on Microsoft Teams. I assumed Anthropic's design plugin ships with a Teams server for chat out of the box. Does it?**

It does not. The design plugin in Anthropic's knowledge-work-plugins repository includes the Slack MCP server for its chat category, and Microsoft Teams appears under the other options. Plugin files refer to this category with the placeholder `~~chat`, which stands for whatever chat tool the user connects. Because any MCP server in a category works, a Microsoft Teams MCP server can fill the `~~chat` role, but Slack is the only server that the plugin includes for it.